**Setting or clearing a model pin for one session**

Once a Claude Managed Agents session exists, the model configuration of its agent is locked, so any per-session difference must be decided beforehand. If one session should run without the agent's `inference_geo` pin, or should get a pin of its own, pass a `model` override (`Model` in C# and Go) while creating that session. To put the pin on the agent itself, set it when saving the agent. The feature is in beta under `managed-agents-2026-04-01`.